Tomasz maintains a research assistant for a university library. It works through long literature searches with Claude, and he notices that every turn uploads the entire exchange again from the first question onward. He wonders whether the repetition can be avoided.

Message threads, a Messages API feature that Anthropic released in public beta on November 2, 2026, removes that repetition. The agent sends its conversation one time. On every later turn it sends only what is new since the last turn instead of the full conversation history. Anthropic says this reduces latency for long-running sessions. In practice, Tomasz adds the `thread` parameter to his requests. The first request carries everything, and each following request carries just the new messages along with the ID of the previous response.